**I've run the Anthropic Terraform provider against the Claude API for a while, always with `organization_id`. What changes in the provider block once we move to Claude Models on Google Cloud (Anthropic managed)?**

The `workspace_id` argument takes over from `organization_id`, and it names the workspace that the provider acts in. Claude Platform on AWS works the same way.

Two consequences matter for your move. The first is ordering: the workspace has to exist before you run `terraform plan`, so have it in place ahead of time. The second is access. Setting `workspace_id` doesn't restrict your cloud credentials, because your cloud's IAM determines what they can reach. If you want those credentials limited, set the limits in IAM rather than in the provider block.